**Questions about tools, skills and limits in a self-hosted sandbox**

These answers concern Claude Managed Agents with a self-hosted environment, where an SDK or `ant` CLI worker on your infrastructure executes the agent's tool calls.

*How do I add my own tool?* Use the SDK. `EnvironmentWorker` serves the built-in toolset unless you go one level lower. Construct `AgentToolContext(workdir=, client=, session_id=)`, get tools through `beta_agent_toolset(env)` in Python or `betaAgentToolset(env)` in TypeScript, and give the resulting tools to `tool_runner()`.

*Is there a step before setting `auto` or `always_ask` on that custom tool?* Yes. The SDK in the process that serves the tool has to be upgraded first, and the setting is applied afterward.

*Where do the agent's skills end up?* Each attached skill lands in `{workdir}/skills/<name>/`, and the download finishes before any tool call starts. With a working directory of `/workspace`, that means `/workspace/skills/<name>/`. `AgentToolContext` performs the download as long as it has both `client` and `session_id`.

*I wrote my own skills downloader. What am I responsible for?* File permissions. The CLI and the SDK set the executable mark on downloaded skill files automatically, and a custom implementation has to set permissions itself.

*Do `allowed_roots` and `read_only_roots` keep shell commands inside those directories?* No. The first list extends the area open to `read`, `write`, `edit`, `glob` and `grep` beyond the working directory, and the second makes `write` and `edit` reject paths beneath its entries. Neither list restricts what `bash` does.